The `whatsapp-campaign-reporting` skill belongs to WhatsApp Business Skills, a plugin by Automations.app listed in the Claude marketplace. Its job is to analyze WhatsApp Business messaging campaigns. The listing names four kinds of input that the analysis uses: exports, dashboard metrics, conversions and cost data.